**Q: Our team has a very particular way of writing release notes, and I'm tired of explaining it in every prompt. Is there something on the Claude Platform meant for this?**

Yes, this is the job of a Skill, a folder built around a `SKILL.md` instruction file that you upload once and attach to Claude API requests. A Skill teaches Claude how your team does something. Release notes are a typical case, as are a status report format or a review checklist. Claude reads the Skill, works through the procedure it describes, and returns output in the shape your team uses.

To decide whether a task deserves a Skill, ask whether the way it gets done matters as much as the result itself. For release notes with a house format, it does.